**Q: Our team reorganized and Claude Tag still seems to have the old picture. How do I clean up what it knows?**

Claude Tag keeps adding memory notes as it works, so they can go out of date when your organization changes. You can ask it to show, correct, or update them at any time from the channel. Start by viewing what it has picked up:

```
@Claude what do you remember about this channel?
```

For an entry that is wrong, supply the right version:

```
@Claude remember for this channel: [corrected version]
```

A stale entry can be pruned:

```
@Claude that's outdated, forget the entry about [topic]
```

Anyone in the channel can ask Claude to add, correct, or remove a note this way.